**Why the next answer is slow after cancelling a research turn**

A user who cancels a running turn, sends a new message and then waits a long time has not hit a hang. In the Chat SDK × Claude Managed Agents quickstart (`managed-agents/chat-sdk` in `anthropics/claude-quickstarts`), the earlier turn is still executing in the Managed Agents session, and the new message is queued behind it. Cancelling ended only the browser's HTTP request, because the bridge between the chat handler and the session ignores that abort. The control responsible is the Stop button, shown in place of Send for the duration of a turn.